Regulatory classification is Section 6 of the default AI impact assessment template in the aia-generation skill, part of the ai-governance-legal plugin in anthropics/claude-for-legal. It holds one subsection for each applicable regime in the regulatory footprint, the list of regimes kept in the team's practice profile. Every subsection states the system's tier with a pinpoint citation to the controlling provision, any prohibited practices triggered, the applicable obligations with citations, the effective or enforcement dates, and any ambiguity or open interpretation.